**Q: Our Claude apps gateway has `provider: anthropic` as the model's only upstream. How much thinking time does each `CLAUDE_STREAM_IDLE_TIMEOUT_MS` value buy?**

In that setup, the default `300000` covers about 20 minutes, `900000` covers about 30, and `1800000` covers about 45. Pick the value whose time covers your longest thinking pause.

Confirm the cause first. Have a developer reproduce the failure with `claude --debug-file ./claude-debug.txt`, then search that file for this line:

```text
Error streaming, falling back to non-streaming mode: Stream idle timeout - no chunks received
```

If developers set `CLAUDE_CODE_DISABLE_NONSTREAMING_FALLBACK` to `1`, the turn ends with `API Error: Stream idle timeout - no chunks received` instead, and the same fix applies. Then deliver the value as an `env` entry in a gateway policy.